On her weekend side project, Hana approves every plan Claude proposes without reading it. She would like the approval step gone, with a copy of each plan kept for later.

Two Claude Code hooks on `ExitPlanMode`, the tool that asks for plan approval before Claude leaves plan mode, cover this. The first is a `PreToolUse` hook, which runs before the call. It returns `permissionDecision: "allow"` and sets `updatedInput` to the tool input it received; for this tool, `"allow"` needs that pairing.

```json
{
  "hookSpecificOutput": {
    "hookEventName": "PreToolUse",
    "permissionDecision": "allow",
    "updatedInput": {
      "plan": "## Refactor auth\n1. Extract...",
      "planFilePath": "/Users/.../plans/refactor-auth.md"
    }
  }
}
```

Deny and ask permission rules are still evaluated. The second is a `PostToolUse` hook, which runs after the tool. It finds the plan content in `tool_response.plan` and the path in `tool_response.filePath`, a different name from the input's `planFilePath`.